**I figured an MCP client only needs to check whether Claude asked for a tool and can print whatever text came back otherwise. Why bother with the other stop reasons?**

Because a refused or cut-off reply could then look like an empty answer. `stop_reason` is the Messages API field that explains why Claude stopped, and the client in the "Build an MCP client" tutorial singles out three values: `tool_use` (Claude wants tools run), `max_tokens` (the reply was cut off) and `refusal` (Claude declined to answer). For the last two it tells the user what happened. Only a value outside those three, which is usually `end_turn`, is treated as a complete reply. The TypeScript client checks `refusal` and `max_tokens` first, then ends the loop when `response.stop_reason !== "tool_use"`.